A Claude conversation whose `tool_result` blocks carry a `status`, or whose request uses the wait tool, can't be submitted for half-price bulk processing as it stands. Both are forms of async tool use. A developer moving tool-using Messages API requests into batches should check for each of them, while other tool use can stay. The rule comes from the Message Batches API, which supports tools but excludes async tools from batch requests.